**`Marketplace "<name>" is registered but was refused (see the debug log)`**

Before v2.1.286, Claude Code showed this line in the `/plugin` **Errors** tab for a plugin marketplace it was ignoring, whatever the reason. In those versions, `claude plugin list` reported the same catalog as `Marketplace <name> not found`, and the reason was written only to the debug log. Current wording is `is added but ignored`, normally followed by a reason. Version v2.1.286 itself phrased the reason and fix sentences differently, for example `Its recorded location is network-shaped or unclassifiable (never probed)`.